**`claude --safe-mode` for performance problems**

`claude --safe-mode` is the restart to use when you want to check whether a plugin, an MCP server, or a hook is the source of high CPU or memory usage in Claude Code.

```bash
claude --safe-mode
```

Watch resource usage after the restart. If it drops, the next step is to debug your configuration to find which plugin, MCP server, or hook is responsible.